**Code review: "Bring all Anthropic SDKs to matching version numbers"**

The pull request adds a policy file for four services that call the Claude API:

```text
C#    Anthropic                                   13.25.0
Go    github.com/anthropics/anthropic-sdk-go/v2   2.27.0
Java  com.anthropic:anthropic-java                3.27.0
PHP   anthropic-ai/sdk                            1.25.0
# TODO: PHP and Go look far behind C#; find 13.x builds
```

**Comment 1, on the TODO.** Please remove it. All four numbers are the latest versions of their own SDKs. PHP at `1.25.0` and Go at `2.27.0` are as current as C# at `13.25.0`.

**Comment 2, on maintaining the list by hand.** The latest versions of the Anthropic client SDKs and the `ant` CLI are served as JSON at `https://platform.claude.com/docs/sdk-versions.json`. Compare against that URL instead of copying numbers from memory.

**Comment 3, on major upgrades.** The policy should treat them separately. By default, each major version of a client SDK sends a single API version. Adopting a new API version, `2026-10-21` for example, means upgrading that SDK to a new major version, so such a change deserves its own review.

**Comment 4, on test notes.** Add a line for each service that names the SDK traits to exercise after an upgrade:

- C# (`Anthropic` on NuGet): .NET Standard 2.0+ and `IChatClient` integration.
- Go: context-based cancellation and functional options.
- Java: the builder pattern, with `CompletableFuture` for async calls.
- PHP (`anthropic-ai/sdk` on Packagist): value objects and the builder pattern.